After a token was pasted into a public chat, an admin at a ticketing platform cut off trust in the signing authority behind Claude's link to the seat inventory service. The developer repairing the link wonders which of the usual steps still matter.

For a Claude Enterprise MCP tunnel whose certificate authority (CA) was already revoked, the replacement still follows the procedure for whatever was supplied at deployment: no certificate, a CA and its key, or a server certificate. Three things change:

1. If a connect token leaked, deploy the new token before anything else.
2. Leave out the step that revokes the old CA.
3. Where the procedure uses a setup token, cleanup still happens. An Owner revokes that token, and on Helm the `tunnel-setup` Secret gets deleted.

For the ticketing team, if the pasted token was a connect token, its replacement goes out first.